**Q: We checked every customer against Anthropic's ZDR eligibility list last quarter. That's a one-time job, isn't it?**

It isn't, because the list changes. Anthropic publishes its zero data retention (ZDR) eligibility list as a series of versions. Every version is one complete CSV file and has its own ID beginning with `elst_`.

When a new version comes out, check again the end customers (the companies you serve with Claude) who didn't match before. For the download itself, fetch the file once for each version and compare all your end customers against that copy. Don't download it again for every end customer you check.